Messages are lost when one instance of a Zoom App sends them while the other instance isn't running. If the main client instance posts data at a time when the meeting instance is not running, nothing stores that data until the meeting instance starts. The reason given by the Zoom plugin's zoom-apps-sdk skill is that messaging between instances with the Zoom Apps SDK's `postMessage()` has no queue.